The SumUp plugin is listed in the Claude plugin marketplace on claude.com and described there as "Skills for SumUp payment integrations across terminal and online checkout flows". It offers guided implementation for developers who are adding SumUp payment processing to their apps. Its scope has two sides: terminal flows, such as in-person apps that work with card readers, and online checkout flows, such as a checkout widget embedded in a site.